**Examples stick better for me than field lists. What does a filled-in `refresh` block look like for Slack in a Claude Managed Agents vault credential?**

Here is one in PHP. In the Managed Agents beta, `refresh` is nested inside the `auth` array of an `mcp_oauth` credential, which you store in a vault with `$client->beta->vaults->credentials->create`. It names Slack's token endpoint, the client ID, the scopes as one space-separated string and the refresh token. The client secret sits one level deeper, under `token_endpoint_auth`.

```php
$refresh = [
    'token_endpoint' => 'https://slack.com/api/oauth.v2.access',
    'client_id' => '1234567890.0987654321',
    'scope' => 'channels:read chat:write',
    'refresh_token' => 'xoxe-1-...',
    'token_endpoint_auth' => [
        'type' => 'client_secret_post',
        'client_secret' => 'abc123...',
    ],
];
```